Set Up Slack Channel, an endpoint of the Claude Tag API (beta, limited to Claude Enterprise organizations), takes Slack's own workspace and channel IDs and gives the channel a Claude Tag settings record. The workspace doesn't have to be set up beforehand. If your organization owns it only through a Slack Enterprise Grid, a company's group of workspaces, and it isn't set up yet, the request is still allowed. As a side effect, the workspace becomes set up too, with no settings.